**Respond automatically (proactive replies) turned on**

Respond automatically is the Claude Tag channel setting for proactive replies. While it is on, Claude picks up each transcript post in which the call recorder includes @Claude. The tag comes from the recorder, so no one on the team needs to tag Claude for the transcript to be processed. Claude then posts the decisions and action items in the thread of that transcript post.